**Comparing Four Skills in the Claude Marketing Plugin That Touch Written Content**

Four skills in the Marketing plugin for Claude deal with copy or with how content performs in search. They overlap in places, and the table sets out what each one produces.

| Skill | What it does | Described contents |
|---|---|---|
| `/draft-content` | Drafts marketing pieces | Blog posts, social media, email newsletters, landing pages, press releases and case studies, with channel-specific formatting and SEO recommendations |
| content-creation | Drafts marketing content across channels | Blog posts, social media, email newsletters, landing pages, press releases and case studies |
| `/email-sequence` | Designs and drafts multi-email sequences | Full copy, timing, branching logic, exit conditions and performance benchmarks |
| `/seo-audit` | Runs a comprehensive SEO (search engine optimization) audit | Keyword research, on-page analysis, content gaps, technical checks and competitor comparison |

The first two rows share the same six formats, so a press release or a case study falls within both draft-content and content-creation.

Email appears in two forms. A newsletter is one of the formats that `/draft-content` handles. A series of connected messages belongs to `/email-sequence`, which is meant for sequences such as onboarding, lead nurture, re-engagement and win-back, and which specifies when messages go out, how the path branches and when a recipient leaves it.

SEO also appears twice. With `/draft-content`, SEO recommendations accompany a draft. With `/seo-audit`, the audit is the whole task, and its intended uses include assessing a site's SEO health and finding keyword opportunities.